**`CLAUDE_CODE_DISABLE_EXPERIMENTAL_BETAS` and MCP tool search**

`CLAUDE_CODE_DISABLE_EXPERIMENTAL_BETAS` keeps MCP tool search off in Claude Code everywhere outside the desktop app's Code tab. Tool search is the default behavior of deferring MCP tool definitions and loading them on demand. While the variable is set, giving `ENABLE_TOOL_SEARCH` a value yourself won't turn the feature back on. An organization has more reach: on Claude Code v2.1.227 or later, its managed settings can keep tool search on under this variable, depending on how users sign in and connect.